**Q: Minimum release for the MCP tunnel setup repairs in Claude Enterprise?**

The floor is release 3.0.0, and it concerns research preview tunnels. Check the tunnel's page in claude.ai. Any one of these signs marks it as a research preview tunnel:

- a **Beta** badge
- a **Beta token**
- no **Connect tokens** section

When such a tunnel runs release 3.0.0 or later, the setup repairs (running setup again, running it with a new token, revoking an unused certificate authority and so on) apply to it. When it runs anything earlier, don't use them. Follow the "Upgrading from research preview" procedure instead, or contact your Anthropic account team.